A pharmacogenomic question about allele function, a CPIC dosing guideline, or a gene–drug interaction can be answered in Anthropic's Claude Science research app from ClinPGx (PharmGKB), through the skill named `clinpgx-database`. When the need is instead a drug label, a recall, an adverse event report, a UNII identifier, or a device 510(k)/PMA record, the data comes from openFDA and the matching skill is `fda-database`. Claude Science groups these two Python skills, which work only if enabled, under pharmacology and safety.